Making one press of Ctrl+X run an action in Claude Code takes two steps in the keybindings file. First, unbind every default chord that begins with it by assigning `null`, using a separate block for each of `Task`, `PermissionPrompt`, `DiffPanel`, `Pane`, `PaneField` and `Chat`. The `Task` block, one of the six, looks like this:

```json
{
  "context": "Task",
  "bindings": {
    "ctrl+x ctrl+b": null
  }
}
```

Second, add an entry for the bare key, such as `"ctrl+x": "chat:newline"`, to the `Chat` block. If some chords stay bound, pressing the `ctrl+x` prefix still enters chord-wait mode for them.